The Omni Analytics plugin for Claude closes its list of 24 tools with five entries: `listContextFiles`, `getContextFile`, `listSkills`, `listLlms` and `queryUsageAnalytics`. The Claude marketplace listing shows these by name and does not explain them individually. Omni Analytics as a whole is described as a way to ask questions about a business through Omni's semantic model.